**Code review: sandbox changes in a repository that uses Claude Code**

The pull request makes two edits. It sets `sandbox.ripgrep` in the project's settings to point Claude Code's sandbox at a different ripgrep binary, and it adds an IPv6 address to the sandbox network domain list without brackets. Its description also makes two claims about permissions and tokens.

**Comment 1: `sandbox.ripgrep` has no effect here.** Claude Code 2.1.232 (August 13, 2026) began honoring this key only from user, managed and `--settings` settings. Project settings can no longer override the binary. If the value moves to server-managed settings, note that the managed settings approval dialog requires approval for `sandbox.ripgrep`, `sandbox.bwrapPath` and `sandbox.socatPath` overrides since that release.

**Comment 2: bracket the IPv6 literal.** Claude Code 2.1.229 (August 12, 2026) made IPv6 literals in these lists bracketed:

```
[::1]:443
```

Ambiguous spellings are enforced fail-closed, and `/doctor` flags them. Please run `/doctor` after the fix.

**Comment 3: the claim about `< file` is out of date.** The description says Bash input redirections are permission-checked like their argument spellings. Version 2.1.232 did introduce that on all platforms, but 2.1.233 (August 14, 2026) reverted it and said a narrower version would return in a later release.

**Comment 4: the GitLab claim is correct.** Version 2.1.232 gave the `glab` CLI config store the same sandbox and credential-path protection as `gh`. It added redaction for `glrt-`, `gloas-`, `glptt-`, `glagent-`, `glimt-`, `glsoat-`, `glcbt-`, `glft-` and `glffct-` tokens, and full redaction for routable `glpat-` and `gldt-` tokens.